**I'm new to research and curious what the company section looks like. How many firms does the sector-overview skill in anthropics/financial-services cover, and what does it say about each?**

The competitive landscape step of the sector-overview skill, part of Anthropic's market-researcher plugin, profiles the top 5-10 players. They are compared in a table with these columns:

| Company | Revenue | Growth | EBITDA Margin | Market Share | Key Differentiator |
|---|---|---|---|---|---|

EBITDA means earnings before interest, taxes, depreciation and amortization. Each company also gets a brief profile: a business description of 2-3 sentences, its strategic positioning and moat, and recent developments (earnings, M&A, product launches). The profile ends with a valuation snapshot of three multiples: P/E (price to earnings), EV/EBITDA and EV/Revenue, where EV is enterprise value.